The comps-analysis skill in the market-researcher plugin of Anthropic's financial-services repository includes a sanity check called the margin test for comparable company analyses. It states the expected ordering as "Gross margin > EBITDA margin > Net margin", where EBITDA means earnings before interest, taxes, depreciation and amortization. The skill describes this ordering as "always true by definition" and lists the test first among its sanity checks.